**How an MCP server knows two subscribe calls mean the same webhook**

Who asked, where events are delivered and what is being listened for fully determine an MCP webhook subscription, so no client-generated `id` exists. The asker is the authenticated subject, in the server's canonical form (an OAuth `sub`, API key ID or service-account name, for example). Subscription arguments match when their canonical JSON is equal. These parts serve for upserting idempotently, finding what to unsubscribe and separating tenants. In SEP-3415, the MCP Events Extension proposal created 2026-10-05, they form the subscription key `(principal, delivery.url, name, arguments)`.